A transcript from a Claude Managed Agents session stays stored until you delete it, because a session is a stateful resource. Workflow runs (beta), which execute an agent's multi-agent program within a session, are marked as not eligible for zero data retention, abbreviated ZDR. The single carve-out from that ineligibility is for Managed Agents that are self-hosted and fall under Legacy ZDR.